# Worked Example: Choosing Zoom Mail API Endpoints for a Mailbox Cleanup Tool

A developer is planning a small tool with two screens, one for tidying email threads and one for viewing and adding email filters. The endpoints come from the Zoom Mail API reference in the Zoom plugin's rest-api skill (anthropics/knowledge-work-plugins), where each endpoint carries an operation ID as its name and uses the base URL `https://api.zoom.us/v2`.

**The thread screen.** The reference offers six Threads operations under `/emails/mailboxes/{email}/threads`: list, get, delete, update (modify), trash and untrash. This screen needs three of them. To populate the view, the tool calls `list_email_threads`, which lists the mailbox's threads. A "Move to trash" button calls `trash_email_thread`, which sends the chosen thread to the TRASH folder. An "Undo" button calls `untrash_email_thread`, which moves the thread out of TRASH.

```
GET  https://api.zoom.us/v2/emails/mailboxes/{email}/threads
POST https://api.zoom.us/v2/emails/mailboxes/{email}/threads/{threadId}/trash
POST https://api.zoom.us/v2/emails/mailboxes/{email}/threads/{threadId}/untrash
```

**The filter screen.** Both calls here share one path, and the HTTP method decides what happens. Showing the existing filters takes a `GET`, the operation `list_email_filters`. Saving a new one takes a `POST`, the operation `create_email_filter`.

```
GET  https://api.zoom.us/v2/emails/mailboxes/{email}/settings/filters
POST https://api.zoom.us/v2/emails/mailboxes/{email}/settings/filters
```

**The remaining step.** The design uses five operations in total. Because the reference notes that scopes are defined per operation and are frequently granular, the developer checks the Zoom API Hub page for each of the five operations to find the exact scope names before implementing the tool.